Building with several leading AI models through a single endpoint is the job that the Claude Marketplace listing assigns to Ramp Router. The listing addresses businesses that want one point of integration for their model requests. It labels the product an AI router, meaning a service that directs each request to a model, and describes Ramp Router as powered by Claude.